**`terraform import` for `anthropic_telemetry_destination`**

The `anthropic_telemetry_destination` resource of the Anthropic Terraform provider supports import through the `terraform import` command. The command takes the resource address followed by the ID of an existing telemetry destination, which is an OpenTelemetry OTLP/HTTP endpoint belonging to an organization:

```shell
terraform import anthropic_telemetry_destination.example_telemetry_destination '<destination_id>'
```

Here `example_telemetry_destination` is only the example resource name, and `<destination_id>` stands for the destination's unique ID, which has the form `tdst_...`.